**Does each ability have to be switched on by hand?**

A developer preparing an agent that tidies translation files for a mobile banking app starts drafting a long configuration, one "on" switch for the shell, another for reading files, another for editing them.

None of those switches is needed. In Claude Managed Agents, a beta feature, the built-in toolset is enabled by adding one entry with `"type": "agent_toolset_20260401"` to the agent's `tools` at creation. Once the toolset is included, every tool in it is enabled by default. Using the Python SDK:

```python
agent = client.beta.agents.create(
    name="Localization Agent",
    model="claude-opus-5-6",
    tools=[{"type": "agent_toolset_20260401"}],
)
```

The default includes `web_fetch` and `web_search`, except on Amazon Bedrock, where those two are not available. A `configs` array is needed only to disable tools or override their settings.